**Full Python config for a GitHub MCP server with no prompts**

*Need a complete create call: agent toolset plus GitHub over MCP, with the GitHub tools running unattended. Python.*

In Claude Managed Agents (beta), declare the server, then set `always_allow` on its toolset:

```python
agent = client.beta.agents.create(
    name="Dev Assistant",
    model="claude-opus-5-6",
    mcp_servers=[
        {"type": "url", "name": "github", "url": "https://mcp.example.com/github"},
    ],
    tools=[
        {"type": "agent_toolset_20260401"},
        {
            "type": "mcp_toolset",
            "mcp_server_name": "github",
            "default_config": {
                "permission_policy": {"type": "always_allow"},
            },
        },
    ],
)
```

The `mcp_server_name` value, `github`, matches the server's `name` in `mcp_servers`. The permission policy replaces the API default for MCP toolsets, `always_ask`, so the GitHub tools run without confirmation. Use `always_allow` only for an MCP server that you trust: calls get no check, and the policy extends to tools the server adds later.